**Memo to an engineering lead: four planning facts about Claude Managed Agents**

*Scope.* Claude Managed Agents supplies managed infrastructure in place of an agent loop that a team wrote for itself. Most of the code that keeps calling the Messages API, runs tools and feeds results back into the history becomes unnecessary. That call is `POST /v1/messages` over HTTP and `ant messages create` in the CLI. In the SDKs it is `client.messages.create()` (Python), `client.Messages.New()` (Go), `client.Messages.Create()` (C#), `$client->messages->create()` (PHP) or `client.messages().create()` (Java and Rust).

*Starting points and maturity.* Two kinds of existing agent have a migration path: custom loops on the Messages API and agents built with the Claude Agent SDK. The feature is in beta, and its beta header is `managed-agents-2026-04-01`.

*Where it runs.* Beta access exists on the Claude API, Claude Platform on AWS, Amazon Bedrock and Claude Models on Google Cloud (Anthropic managed). A Bedrock project should begin with the Claude Managed Agents for Amazon Bedrock guide, because some general migration steps do not apply there as written.

*Where the conversation lives.* A Messages API loop holds the messages array in the application and sends it again on every turn. A Managed Agents session, by contrast, is a stateful resource that stores history on the server while the client sends and receives events. Transcripts persist until you delete them. Managed Agents is not eligible for zero data retention (ZDR); the one exception is self-hosted Managed Agents under Legacy ZDR.